A Skill that says "field" in one paragraph and "box" in the next for the same thing has a terminology problem. One that describes its output only in general terms has an example problem, and one that explains a multi-stage job without distinct steps has a workflow problem. The fixes for an Agent Skill written for Claude are to use consistent terms throughout, to give concrete examples in place of abstract ones, and to lay out workflows as clear steps. All three belong to the core quality checks done before sharing.